Higgsfield MCP connects the Higgsfield AI creative production platform to Claude. Once it is connected, a user can develop ideas and generate images, videos, and voiceovers within the same Claude conversation. The Higgsfield AI listing on the Claude Marketplace presents this capability under the heading "Create directly from Claude."